**`background_tasks_changed` system message**

`background_tasks_changed` is a system message introduced in version 0.3.203 of the Claude Agent SDK for TypeScript. It carries the full set of live background tasks and is sent on every membership change. Consumers can use it to track background activity as a level, meaning the current set of tasks, instead of pairing `task_started` and `task_notification` edges.